A nurse educator uses Claude to prepare training handouts during the week and to plan family trips on weekends, and both kinds of task appear in the same list wherever she signs in. Her workaround, using the laptop for work and the phone for home, changes nothing. With Claude Cowork in the cloud, sessions and files are saved to the Claude account, so the same ones are available on desktop, web, and mobile.

The way to keep work and home apart is a separate Claude account for each. Cowork is available on paid plans (Pro, Max, Ultra, Team, and Enterprise), which matters for any account she wants to run tasks from. Borrowing her partner's sign-in for the home side isn't an option, because shared logins aren't supported.